Marcus, a consultant, has been recording client meetings with TwinMind for a while and has built up plenty of transcripts there. Before he connects it to Claude, he wants to know whether he'll have to sign up again and begin with an empty history.

He won't need a new account. The TwinMind connector for Claude works with the user's existing TwinMind account. TwinMind is the AI meeting memory app that captures and transcribes meetings and makes them searchable from Claude, and the connector is what lets Claude search notes and summaries, retrieve action items, and fetch full transcripts. Marcus can add the connector from TwinMind's page in the Claude marketplace and use the TwinMind account he already has.